Crossword hints should be a line or two, yet a puzzle app built on Claude Opus 5 returns small essays. The developer turned down the setting that governs how hard the model works, expecting shorter hints, and the hints stayed about as long.

That setting is the effort parameter, and on Claude Opus 5 it controls how much the model thinks rather than how much it says. Lower effort can reduce thinking volume, but it does not reliably shorten the visible response. The `low` and `medium` levels remain the primary control for token cost and response time wherever quality holds, so the puzzle app can keep the lower level if its evals support it.

Length needs its own instruction in the prompt, for example:

```text
Keep responses focused, brief, and concise. Keep disclaimers and caveats short, and spend most of the response on the main answer.
```